**We export Claude Code telemetry over gRPC from Linux and macOS machines. `HTTPS_PROXY` is set, yet the telemetry doesn't use the proxy. What are we missing?**

The lowercase variables. On macOS and Linux, the gRPC exporter disregards the uppercase proxy variables. To send Claude Code's gRPC telemetry through a proxy that accepts `http://` connections, set these two in addition:

- `https_proxy`: the proxy's `http://` URL. Claude Code's other requests will then use this address as well.
- `no_proxy`: all of the hosts from your `NO_PROXY` list, comma-separated. Leave out spaces, ports, and `*`.

```bash
export https_proxy=http://proxy.example.com:8080
export no_proxy="localhost,192.168.1.1,example.com"
```

If your `NO_PROXY` list uses spaces as separators, convert it to commas for `no_proxy`.